**When to send Anthropic a request id**

After a dropped thinking block or a 400 from the Claude API's preserved thinking check, the first question is whether the client changed anything between the two requests. If comparing them turns up no difference and their digests agree, the client has nothing to repair. The right step is to pass the request id to Anthropic. This outcome has no name in the diagnosis, since it carries no pattern at all.